The OpenShell gateway runs on the sandbox host in the openshell-policy architecture (`anthropics/claude-quickstarts`), which sandboxes Claude Managed Agents sessions. It handles sandbox lifecycle, policies, the proposal inbox, hot reload of network rules and a buffered stream of each sandbox's log. Two other OpenShell components work beside it. The sandbox supervisor, one per sandbox, enforces the policy outside the agent's process and streams every network decision to the gateway as an OCSF event. `openshell-prover`, also on the sandbox host, makes every containment decision.